**The event stream can be closed by the server after silence**

The event stream of a Claude Managed Agents session delivers events to the client as they occur. In a session created with async tools, it can go several minutes without carrying any event, for example while a single long tool call is running. After such a silence the server can end the stream, and it raises no error when it does. A clean close therefore says nothing about whether the turn has finished, and the client reconnects until the turn is over.